Organization settings > Organization in Claude, and Settings > Members in Claude Console, are where another Admin or Owner can restore a colleague's role. This is one fix for someone who lost Admin or Owner access after enabling group mappings, which assign roles from Identity Provider groups under JIT or SCIM provisioning. The affected person contacts another Admin or Owner of the organization and has them change the role back to Admin or Owner on that page.